**Q: Zoom Plugin directory layout: what's where?**

The Zoom Plugin in partner-built/zoom-plugin of the anthropics/knowledge-work-plugins repository lists five items in its layout. `.claude-plugin/plugin.json` is the Claude plugin manifest. `.mcp.json` is the bundled Zoom MCP server definition. `skills/` contains all plugin skills along with their supporting references. `README.md` is the user-facing overview. `CONNECTORS.md` holds notes on the bundled MCP connectors. As a practical guide, read `README.md` for a general introduction, open `.mcp.json` and `CONNECTORS.md` for anything about the bundled MCP servers, and look in `skills/` for workflows such as `skills/start/SKILL.md`.